A product manager at a tutoring startup keeps collecting comments from teachers about an AI tool's output. She asks a developer whether any published example covers a setup that gets better from people's feedback.

The developer points to the Building Effective Agents Cookbook in the GitHub repository anthropics/claude-cookbooks. Among its Jupyter notebooks is one titled "Build a Self-Improving Harness from Human Feedback", and that title names the topic she raised. The location needs some care: the other notebooks linked in the cookbook's README are directly in `patterns/agents`, while this one is in its own subfolder. Relative to `patterns/agents`, the path is:

```
self_improving_harness/self_improving_harness.ipynb
```

It is also the last link in the Getting Started list of `patterns/agents/README.md`, so they can reach it from there.